**Model strings listed for Create Agent**

Create Agent (`POST /v1/agents`), the beta Claude API endpoint for Claude Managed Agents that requires `managed-agents-2026-04-01` in the `anthropic-beta` header, lists a set of model strings for its `model` parameter. They include `claude-opus-5-6`, `claude-sonnet-5-6`, `claude-fable-5-2`, `claude-haiku-5-5`, `claude-sonnet-5-5`, `claude-opus-5-5`, `claude-fable-5-1`, `claude-sonnet-5`, `claude-fable-5`, `claude-opus-5`, `claude-opus-4-8`, `claude-opus-4-7`, `claude-opus-4-6`, `claude-sonnet-4-6`, `claude-haiku-4-5` and `claude-haiku-4-5-20251001`. The chosen string names the model that will power the agent.